**Q: Apart from the colored bars next to the headers, which other design touches does fsi-strip-profile want?**

Three more. The fsi-strip-profile skill, which creates investment banking company profiles as part of the investment-banking plugin in Anthropic's anthropics/financial-services repository, lists these visual elements alongside its brand-colored accent bars:

- A thin horizontal divider line separates the top quadrants from the bottom quadrants.
- The company logo goes in the top-right corner, if one is available.
- Tables carry subtle gridlines in light gray, hex code #CCCCCC.

Of the three, only the logo comes with a condition, since Claude is told to include it when it is available.